**A pairing conversation: taking one tool away from a Managed Agents agent**

Two developers are building an agent with Claude Managed Agents, using cURL and the beta header `anthropic-beta: managed-agents-2026-04-01`.

**Priya:** I want this agent to keep its built-in tools but lose `bash`. Where does that go?

**Tom:** In the agent definition. You send it to `POST https://api.anthropic.com/v1/agents`, and `tools` sits at the top level of that body, beside `name` and `model`.

**Priya:** My `tools` array has one entry, of type `agent_toolset_20260401`. I don't see a separate entry for `bash` that I could delete.

**Tom:** That entry stands for the agent toolset as a whole, and you adjust it on two levels. `default_config` is a single object whose settings cover the whole toolset. `configs` is an array, and every item in it is an exception for one tool.

**Priya:** How does an item say which tool it means?

**Tom:** Through `name`. Values such as `bash`, `web_fetch` and `web_search` go there. Add `"enabled": false` and that tool is off.

**Priya:** So the default says on, and one exception says off:

```json
{
  "type": "agent_toolset_20260401",
  "default_config": { "enabled": true },
  "configs": [
    { "name": "bash", "enabled": false }
  ]
}
```

**Tom:** Yes. The agent is denied `bash` and keeps the rest of the toolset. Look at the web tools next, though. Unless the job needs the web, `web_fetch` and `web_search` should each get an item with `"enabled": false` too.

**Priya:** Can I start the session first and define this later?

**Tom:** No, a session needs an agent that already exists. A session can override `model`, `system` or `tools` for itself alone, with the `agent_with_overrides` form of `agent`, but the agent comes first.